Lightbringer is a plugin listed in the Claude marketplace that adds patent and invention management to Claude. A user connects their Lightbringer organisation and then works with the organisation's intellectual property (IP) directly in the chat. From there the user can search the portfolio, draft inventions, validate them, submit them, and collaborate on patent reviews without leaving the conversation.